Engineers at a water utility ask a Java assistant to simulate pressure across the pipe network before closing a valve. One simulation takes seven minutes. Today the service blocks a thread and returns nothing, not even the quick map lookups requested in the same turn.

Without async tools, the Claude Messages API gets none of a turn's tool results until the slowest call returns. With them, the service answers the simulation call as running and sends the outcome later. The Java SDK expresses each piece as a builder:

```java
// client with 10 retries
AnthropicOkHttpClient.builder().fromEnv().maxRetries(10).build()

// wait tool for tools
ToolUnion.ofWaitTool20261101(
    WaitTool20261101.builder().maxWaitSeconds(600L).build())

// running result
ToolResultBlockParam.builder()
    .status(ToolResultBlockParam.Status.RUNNING)
```

The wait tool, which Claude uses to pause until a result arrives, gets wrapped in `ToolUnion`, and its maximum is written `600L`. The service answers the `wait` call itself, so the waiting happens in the utility's code. A block with a status can't also set `is_error`.